One beta header must stay out of Messages API requests made by HIPAA-enabled organizations on Claude Platform, or the call comes back as a 400 error. Setting `thinking.type` to turn off thinking isn't the cause, since that feature is HIPAA eligible. The ineligible feature is thinking titles, and the header to remove is `thinking-display-titles-2026-12-01`.